When `setup init` attaches to or creates an MCP tunnel on Claude Platform, it proves its identity through Workload Identity Federation, and for that it needs an identity token from a single source. Defining both possible variables does not meet the requirement, and defining neither fails it too. Choose one: `ANTHROPIC_IDENTITY_TOKEN` or `ANTHROPIC_IDENTITY_TOKEN_FILE`. MCP tunnels are offered on Claude Platform as a research preview.